**Present, nullable, or omitted: three behaviors of block fields**

Parsing code for Inference hooks (Claude Enterprise only) meets three kinds of field in content blocks. Some are never `null`: every block's `type`, `text` on a `text` block, and `content` and `is_error` on a `tool_result`. Others turn `null` when Anthropic doesn't know the value, among them `media_type` and `tool_name`. One is either an object or missing altogether, depending on whether the `tool_use` block sits in a tool call frame, and that field is `tool_info`.